**Asking the user for clarification mid-run**

When an agent built on the TypeScript Agent SDK needs the user to clarify something while it runs, it sends a required list called `questions`. Each entry holds the `question` text, a `header`, a `multiSelect` boolean and `options`, where an option has a `label`, a `description` and an optional `preview`. The call may also carry `answers` (a `Record<string, string>`), `annotations` (entries with optional `preview` and `notes`) and `metadata` (optional `source`). The tool is `AskUserQuestion`, typed as `AskUserQuestionInput`.

```typescript
const input: AskUserQuestionInput = {
  questions: [{
    question: "Which database should I use?",
    header: "Database",
    options: [
      { label: "PostgreSQL", description: "Separate database server" },
      { label: "SQLite", description: "Single local file" }
    ],
    multiSelect: false
  }]
};
```